"Preserved records" is one of the data categories on Claude Platform that customer-managed encryption keys (CMEK) don't cover. The term refers to specific records that Anthropic can preserve in three narrow cases. The ability exists even when CMEK is enabled, and the records are encrypted with Anthropic's key rather than the customer's.